**Choosing a Claude Code session from a list restores only plan mode**

If you picked a saved conversation from a list at startup and its earlier `auto` or Manual mode wasn't restored, that is how the Claude Code session picker works. It applies the permission mode a new session would have under the same command line and restores just one stored mode, plan mode. Even that is skipped when you pass `--permission-mode`, `--dangerously-skip-permissions` or `--fork-session`.

You reach the picker in three ways: running `claude --resume` with no argument, running `claude --from-pr <number>` to filter by pull request, or giving `claude --resume` a name shared by several sessions.